**Q: Adding a second S3 bucket to replace the one behind our EFS workspaces. Reuse the Terraform folder we already have, or start fresh?**

Start fresh. A replacement Amazon S3 bucket for Enterprise Frontier Safeguards (EFS, in beta) belongs in a Terraform folder of its own, and CloudFormation users give it a stack of its own.

The danger is in repointing what already exists. If you update the current stack to target the new bucket, Anthropic loses access to the old bucket while your data is still in it. New Sealed Safety Data can also continue going to the old bucket for a while after a move, so removing that access early can cost you new data.